**Q: How do MCP Server Cards relate to that AI Card project on GitHub? Are they run by the same people?**

The AI Card effort (github.com/Agent-Card/ai-card) is external to the MCP Server Card Working Group, the Model Context Protocol group that defines Server Cards and their discovery. The Working Group's charter connects the two in a specific way: as cross-ecosystem coordination, the group is to give the AI Card effort a recommendation on how to interact with MCP Server Cards. One point is described as still open. The charter, first recorded on 2026-03-26, lists an ongoing discussion on whether an AI Catalog can link directly to an MCP Server Card, and how such a link would work.